A founder who sells network equipment through resellers expected an employment law tool to begin with hiring rules. The first business question was about what her company does.

That question opens Part 1 of the cold-start interview in the employment-legal plugin from Anthropic's claude-for-legal repository. Part 1 is called the footprint and takes 2-3 minutes. The skill calls the company's business "the single most important context," because a SaaS vendor's playbook, a hardware distributor's playbook and a services firm's playbook are completely different.

She does not have to type a description. She can paste a link to the company website, its "about" page, its Wikipedia article or its latest 10-K, and Claude is to extract what it needs. Alternatively, one sentence will do: what she sells, to whom, and how (direct sales, channel, marketplace or subscription).